**Q: I'm about to cover a company with its own shops plus an online business. Does the initiating-coverage skill have a way to model revenue by how things get sold, including store numbers?**

It does. Task 2 of the initiating-coverage skill, in the equity-research plugin of Anthropic's financial-services repository, includes a revenue-by-channel template that is used only if applicable to the company. It splits revenue into direct sales, e-commerce/online, wholesale/partner, retail stores and other channels, ending in total revenue. The retail stores part has three rows: revenue from company-owned stores, store count and sales per store. Without the year columns, the labels are:

```
Direct Sales
E-commerce/Online
Wholesale/Partner
Retail Stores
  Company-owned stores
  Store count
  Sales per store
Other Channels

TOTAL REVENUE
```